# How to run a Claude API Python sample on Claude Models on Google Cloud (Anthropic managed)

Claude API code samples create the Claude API client and read an API key. Moving one to Claude Models on Google Cloud (Anthropic managed) takes two edits: the import and the client constructor. These steps assume that account setup, the `roles/claude.user` role and Application Default Credentials (ADC, Google's mechanism for finding credentials) are in place.

**1. Install the package.** The SDK client for this offering is in beta.

```bash
pip install -U "anthropic[google_cloud]"
```

**2. Tell the client which project and workspace to use.**

```bash
export ANTHROPIC_GOOGLE_CLOUD_PROJECT="my-project-id"
export ANTHROPIC_GOOGLE_CLOUD_WORKSPACE_ID="wrkspc_01AbCdEf23GhIj"
```

When you pass no project in code, the client looks first at `ANTHROPIC_GOOGLE_CLOUD_PROJECT` and next at `GOOGLE_CLOUD_PROJECT`. With neither set, it falls back to the project that ADC reports, which works only when the credential type carries a project.

**3. Swap the import and constructor.**

```python
from anthropic import AnthropicGoogleCloud

client = AnthropicGoogleCloud()

message = client.messages.create(
    model="claude-opus-5-6",
    max_tokens=1024,
    messages=[{"role": "user", "content": "Hello, Claude"}],
)
print(message)
```

**4. Check the model.** Model IDs are the same as on the Claude API, so an ID needs no translation, and the offering follows the Claude API's lifecycle schedule. If your Anthropic organization lacks access to the requested model, the call returns a 404 `not_found_error`.

The sample calls Claude Opus 5.6. If you have a zero data retention (ZDR) arrangement, confirm that it applies to Claude Opus 5.6 before running the code.